When a prototype needs more than a tweak to one element, such as a loading screen it lacks or a further alternative to compare, the method in Claude Design is to ask Claude in the conversation beside the canvas. For a page missing several states, you might ask Claude to show how it handles empty, error and loading conditions, with each version on a separate artboard (the canvas frame that holds one screen) placed next to the existing screen.